While tuning prompts for a home-fermentation coach, a developer wants a log line whenever `claude-fable-5-2` declines and the backup model carries on, naming both models.

The requests already use the Claude API's beta `fallbacks` parameter, which re-runs a policy-declined request on another model in the same call. The handovers are recorded in `response.content` as blocks of type `fallback`. In each, `from.model` names the model that declined and `to.model` names the one that continued. In TypeScript:

```typescript
for (const block of response.content) {
  if (block.type === "fallback") {
    console.log(`${block.from.model} declined; ${block.to.model} continued`);
  }
}
```

There is one block per model that ran and declined on this turn. Sticky turns, where sticky routing has the fallback model serve the turn, carry no such block. The loop therefore logs switch points, and a silent loop does not show that `claude-fable-5-2` answered.